**Worked example: from one exact entry to an owner wildcard in Claude Code**

An administrator wants every Claude Code user to have the `acme-corp/plugins` marketplace and no unapproved ones. She deploys a `managed-settings.json` with `strictKnownMarketplaces` to restrict additions and `extraKnownMarketplaces` to pre-register the marketplace:

```json
{
  "strictKnownMarketplaces": [
    { "source": "github", "repo": "acme-corp/plugins" }
  ],
  "extraKnownMarketplaces": {
    "acme-tools": {
      "source": { "source": "github", "repo": "acme-corp/plugins" }
    }
  }
}
```

The first key holds the source object directly, while the second nests it under the name `acme-tools`.

Her allowlist entry is matched exactly, like every entry other than owner wildcards, `hostPattern` and `pathPattern`. For `github` and `git` sources, exactness covers `repo` or `url` along with the optional `ref` and `path`, each of which must be equal or undefined on both sides. A source for the same repository with `"ref": "main"` counts as a different source. So does one with `"path": ".claude-plugin/marketplace.json"`. Her entry allows neither.

More teams then publish marketplaces, so she changes the allowlist `repo` to `"acme-corp/*"`. This owner wildcard matches every repository under the `acme-corp` owner. It requires Claude Code v2.1.223 or later and works only in `strictKnownMarketplaces` and `blockedMarketplaces`, so the `extraKnownMarketplaces` entry keeps its full repository name.

The source with a `path` now passes, because an allowlist wildcard without `path` matches any path inside the repository. Had she put a `path` on the wildcard, only that exact value would match. In `blockedMarketplaces`, a wildcard without `path` blocks all paths of the repositories it matches.